A new client has arrived with a mixed account: a few index funds, some bonds bought one at a time, and a holding or two that fit no usual category. The advisor wonders whether one tool can look across all of it or only at the funds.

The listing for BlackRock Advisor Center, a connector in the Claude marketplace, says financial advisors can review a portfolio, see what drives risk, evaluate concentration and cost, and explore changes. The investment types it names are ETFs (exchange-traded funds), mutual funds, individual bonds, SMAs (separately managed accounts), model portfolios, and alternatives.

To explore changes across that range, the advisor can use a prompt the listing suggests: "Show me ETFs, mutual funds, individual bonds, SMAs, model portfolios, or alternatives I could evaluate for this portfolio." The connector supplies analytics and does not provide investment advice.